**Q: I assumed the Claude Agent SDK library creates OpenTelemetry spans inside my app's process and ships them out. Is that how it works?**

No. The Claude Agent SDK generates no telemetry itself. It launches the Claude Code CLI as a child process and talks to it over a local pipe, and the OpenTelemetry instrumentation is built into that CLI. The CLI records spans around each model request and tool execution, emits metrics for token and cost counters, and emits structured log events for prompts and tool results.

The SDK's role is to pass your configuration, in the form of environment variables, through to the CLI process. The CLI then exports directly to your collector.